The Rivet Event-Driven API Orchestrator is a use case in `zoom-general`, the cross-product reference skill of the partner-built Zoom plugin in Anthropic's knowledge-work-plugins repository. It describes a Node.js backend that combines Zoom webhooks and API actions through Rivet module clients. The skills mapped to it are `rivet-sdk`, `zoom-oauth` and `zoom-rest-api`; although webhooks are involved, `zoom-webhooks` is not in its list.